**Q: We reach Claude three ways: directly, through AWS and through Google Cloud. Do I need a different version header for each when I fetch a flagged message?**

No. The curl examples for Get Review Item (`GET /v1/compliance/review/items/{item_id}`, in the Claude API's beta Compliance API) send the same header on all three platforms:

```bash
-H 'anthropic-version: 2026-10-21'
```

That value appears in the call to the direct Anthropic API, in the call to Claude Platform on AWS, and in the call to Google Cloud (Anthropic managed). The host and the authentication are what change. The direct API takes a bearer token at `api.anthropic.com`, AWS uses SigV4 signing at a regional host, and Google Cloud takes a Google access token at `claude.googleapis.com`.